The `self` value of `bill_to` tells the Claude API that your app's own organization pays for a request. It is part of Linked billing, the beta feature that otherwise lets a linked customer's Claude organization pay. In a message batch, omitting the `billing_policy` field altogether leads to the same outcome, and the request is billed to you as usual. Message Batches can't bill a customer, so each batched request should take one of these two forms. An organization that Anthropic has limited to billing customers can't use Message Batches.